**Thinking summaries that vanish after a model upgrade**

An interface that shows reasoning summaries from Claude Opus 4.6 goes blank after a switch to Claude Opus 4.7 unless the Claude API request asks for them. The cause is the default of `thinking.display`. Opus 4.6, Sonnet 4.6, Opus 4.5 and Haiku 4.5 start from `"summarized"`. Opus 4.7, 4.8, 5, 5.5 and 5.6, Sonnet 5, 5.5 and 5.6, Haiku 5.5, Fable 5, 5.1 and 5.2, and Mythos 5, 5.1, 5.2 and Preview start from `"omitted"`. Setting the value explicitly restores the summaries on Opus 4.7:

```json
{"thinking": {"type": "adaptive", "display": "summarized"}}
```